**`USE_CACHED_RESULT` in the Snowflake SQL API v2**

`USE_CACHED_RESULT` is a session parameter, `"true"` by default, that governs Snowflake's result cache. With the cache in use, identical queries from the same role are answered for free, with no warehouse time. Setting the parameter to `"false"` bypasses the cache for cases that need fresh data, as the snowflake-api skill reference in Anthropic's claude-tag-plugins repository explains.

```json
"parameters": { "USE_CACHED_RESULT": "false" }
```